A train-enthusiast app asks Claude about a historical timetable book of 90 pages, each crammed with minuscule columns and scanned route maps. The request fails, which puzzles the developer, since Claude Platform's PDF support allows 600 pages per request, or 100 when the context window is under 1M tokens. Page count is only one ceiling. A dense PDF, meaning many small-font pages, complex tables or heavy graphics, can use up the context window (the token space a request has) before the page limit is reached. Moving the file to the Files API is no guarantee either, because large PDFs can fail early there as well. The suggested fix is to split the book into sections, say one per railway line. Since each page is processed as an image, downsampling the embedded scans can also help with a large file.